Token Weather, a Claude Code mod in the anthropics/claude-code-playground repository, draws its chart of context use over the last 12 turns as a row of block characters, such as `▁▂█`. That was a change from the original idea, which drew the chart with the `Svg` element through `ui.render` on the `AbovePrompt` component. The terminal can't draw `Svg`, so the build replaced it with characters.